`anthropic-beta` and `anthropic_beta` carry the same Claude beta names in different places. The first is a header, read by the Claude API, Claude Platform on AWS, Microsoft Foundry, Google Cloud and Claude in Amazon Bedrock (`bedrock-mantle` endpoints):

```
anthropic-beta: thinking-binding-controls-2026-08-01
```

The second is an array in the request body, read by Amazon Bedrock's InvokeModel API, with one name per element:

```json
"anthropic_beta": ["thinking-binding-controls-2026-08-01"]
```

A beta keeps its name on every platform that accepts it, though not every platform accepts every beta.